`ERROR:root:XML parsing error: mismatched tag: line 13, column 2` was logged in the recorded end-to-end run of the Claude Cookbook guide "Retrieval augmented generation" (July 2, 2024). It signals that a judge model's verdict could not be parsed as XML. The judge, Claude 3.5 Sonnet, was comparing a generated answer with a reference answer, and its explanation contained the literal tags `<thinking>` and `<answer>` without closing them. Parsing failed on that verdict even though the judge had written `<is_correct>true</is_correct>`.